An IT administrator at a bicycle distributor is asked by four department heads whether one Claude add-on for NetSuite would serve all their teams. Before answering, he wants a plain inventory of what comes in the package.

The NetSuite SuiteSkills plugin, listed in the Claude marketplace, shows five skills under "What's included":

- `netsuite-suiteskills-customers-sales`, for Customers & Sales
- `netsuite-suiteskills-finance`, for Finance and Accounting
- `netsuite-suiteskills-onboarding`, for orientation to SuiteSkills or a connected NetSuite
- `netsuite-suiteskills-operations`, for Inventory and Operations
- `netsuite-suiteskills-workforce`, for Workforce

Four of the five match business areas, so he can point the sales, finance, warehouse and staffing leads to one skill each. The remaining one, the onboarding skill, is for users who ask how to get started or which skills are available.